A startup making a board-game rules explainer has settled on Claude Opus 5.6 and wants its long answers to finish sooner. It has not yet chosen where to buy access, and the founders are comparing the Claude API, Google Cloud and Microsoft Foundry.

What they want is fast mode, which runs the same model at up to 2.5x higher output tokens per second for premium pricing. For Claude Opus 5.6 it narrows the choice to two platforms: Claude Models on Google Cloud (Anthropic managed) and Claude Models on Google Cloud (Google managed). Fast mode for this model is not listed for the Claude API or Microsoft Foundry.

Both Google Cloud platforms offer it through the Messages API, with `speed: "fast"` on the request. Should the founders later build on Managed Agents, the Anthropic managed platform is the one that lists Claude Opus 5.6 fast mode for that API.